**Three Phases for Deploying Claude-Powered Agents in Finance**

Chapter 6 of Anthropic's financial services guide to building autonomous AI agents describes how a financial institution can deploy Claude-powered agents on AWS. The guide holds that such work needs planning that addresses regulatory requirements, risk management and operational resilience, and it divides the roadmap into three phases: prove value with a pilot, expand strategically, and scale across the enterprise.

The first phase is deliberately narrow. Anthropic recommends a problem that is painful but contained, and names equity research support and tier-1 customer inquiries as good candidates. Anything that touches core trading systems should be avoided initially.

Expansion in the second phase runs along three lines. Agents are connected to more systems, such as market data feeds, CRM systems and risk databases. Single agents give way to teams of agents; in the guide's example, research agents feed portfolio construction agents, and simple workflows come before any attempt at complex orchestration. The human side grows too, as the institution builds an AI team that mixes technologists with business experts. The guide's reason is that the best agents come from teams with a deep understanding of both domains.

In the third phase, the institution deploys agent networks for complex workflows, with automated compliance checks and continuous portfolio rebalancing given as examples. Governance at this stage should align with model risk guidelines like SR 11-7, which the guide translates into two practices: document everything, and make decisions auditable.